A senior scientist doubts that an AI model can be more than a search box for someone with his training. He asks how experts at a major drugmaker regard it, and whether their trust has changed over time.

Anthropic's case study "Speeding up new medicine discovery" addresses both points for Bristol Myers Squibb (BMS). It says each model generation widened the scope of work that BMS entrusted to Claude. With Claude Opus, the company's experts were treating Claude as a PhD-level advisor and thought partner. That description is the case study's account of how BMS experts used Claude Opus. The case study also noted that several new use cases were under evaluation at BMS, which had been using Claude since 2023.